**Why doesn't the Up arrow always bring back my previous prompt in Claude Code? Sometimes it just moves the cursor.**

When your input covers more than one visual row, whether it wrapped or you wrote multiple lines, the `Up` and `Down` arrows move the cursor inside the prompt first. Once the cursor sits on the first or last visual row, another press navigates command history. `Ctrl+P` and `Ctrl+N` behave the same way.

One exception applies: while you have messages queued, `Up` from the first row takes those queued messages back and does not step into history. To look for a particular earlier command, press `Ctrl+R`, which runs an interactive reverse search through your command history.